**What Claude Code keeps when it shrinks an oversized conversation**

Ordinarily the newest exchanges survive intact and the oldest become a summary. When not even one whole exchange can be summarized, the outcome depends on how the conversation ends. If your prompt is last, it is preserved verbatim and all that precedes it is summarized; otherwise the entire conversation is. Claude Code skips this fallback when what it would carry forward has no model reply and less than about 1,000 tokens you wrote. Versions before v2.1.269 lacked the fallback, and such sessions repeated the error every turn. This is how automatic compaction responds to `Prompt is too long`.